**Where the Amazon Bedrock wizard saves its result**

The Claude Code Amazon Bedrock wizard saves its result to the `env` block of your user settings file, so you don't need to export environment variables yourself. By default that file is `~/.claude/settings.json`. When the `CLAUDE_CONFIG_DIR` environment variable is set, the wizard writes to `$CLAUDE_CONFIG_DIR/settings.json` instead.